**Q: I installed the partner-built Zoom plugin for Claude and noticed a skill called `zoom-general`. Should I treat it as the main entry point for any Zoom question?**

No. `zoom-general` is background reference, and its own guidance is to prefer the plugin's workflow skills first, such as `/start` or `/setup-zoom-oauth`. The skill lives at `partner-built/zoom-plugin/skills/general/SKILL.md` in Anthropic's knowledge-work-plugins GitHub repository and describes itself as a cross-product Zoom reference skill, meaning it covers questions that span several Zoom products.

It is meant for use after the workflow is clear, when you need shared platform guidance, app-model comparisons, authentication context, scopes, marketplace considerations or API-vs-MCP routing. That last item is the choice between Zoom's REST API and Zoom's MCP servers.